**Finding models that decide their own amount of thinking**

One thinking type leaves the choice to the model, which decides whether it thinks and how much. That type is called 'adaptive'. To learn from Terraform whether a particular model accepts it, a configuration using the Anthropic Terraform provider looks at the model's entry in the `anthropic_models` data source and reads the read-only Boolean `supported` inside `items.capabilities.thinking.types.adaptive`.

```text
items.capabilities.thinking.types.adaptive
  supported  (Boolean, read-only)
```